**`sandbox.files.enabled` and `sandbox.workspace.size`**

`sandbox.files.enabled` is the sandbox values file setting that turns on file copying for self-hosted Claude Managed Agents on Kubernetes. Set it to `true` in the values file of each environment:

```yaml
sandbox:
  files:
    enabled: true
```

`sandbox.workspace.size`, set in the same file, must be high enough for three things together: the files attached to a session, the session's outputs, and its working directory. Copying belongs to the Files API, which is in preview on self-hosted servers.